A DevOps consultant has patched the Anthropic Terraform provider on his laptop and wants Terraform to use his modified copy rather than the published one. The answer is `dev_overrides`, a setting that points Terraform straight at a repository checkout.

He first builds the provider binary:

```sh
$ scripts/build-provider
```

Next he edits `~/.terraformrc`, or creates it if it does not exist, so that it looks something like this:

```hcl
  provider_installation {
    dev_overrides {
      "anthropics/anthropic" = "/local/path/to/this/repo"
    }
    direct {}
  }
```

The key `"anthropics/anthropic"` is the provider's source address. He replaces `/local/path/to/this/repo` with the path to his own checkout of anthropics/terraform-provider-anthropic, and he keeps `direct {}` inside the `provider_installation` block.